**Detecting an incomplete notebook read (TypeScript Agent SDK)**

When a notebook is too big for the `Read` tool to return whole, the `cells` array contains just a portion of it. Code that assumes every cell is there should check for this case first. The TypeScript Agent SDK signals it on the `"notebook"` member of `FileReadOutput` with an object holding `firstCell` and `totalCells`, found at `file.part`.

```typescript
import type { FileReadOutput } from "@anthropic-ai/claude-agent-sdk/sdk-tools";

function notePartial(out: FileReadOutput) {
  if (out.type === "notebook" && out.file.part) {
    console.log(out.file.part.firstCell, out.file.part.totalCells);
  }
}
```